**Questions and answers about the SlickTrip plugin**

*What is SlickTrip for?*
Listed among the plugins in the Claude marketplace, SlickTrip searches flights, hotels and seats and sends an alert the moment a price drops. Its listing puts the purpose this way: "SlickTrip watches travel prices so you do not have to refresh a search."

*Can an alert be changed after it is created?*
Yes. A SlickTrip user can alter an alert's price bar, switch the channel through which it notifies them, or stop it entirely. They can also ask for an account of what they are tracking whenever they like.

*Can a trip be passed to someone else?*
SlickTrip lets a user share a trip as a link.

*Which tools relate to hotels?*
Six of the plugin's tools carry "hotel" in their names: `search_hotels`, `hotel_details`, `hotel_price_calendar`, `hotel_booking_options`, `track_hotel` and `add_hotel_bucket_list`.

*Which tools are the watch tools?*
There are five: `watch_list`, `watch_details`, `watch_change`, `watch_stop` and `check_my_watches`.

*What other tools sit outside the flight, seat, hotel and watch groups?*
SlickTrip's tool list also names `find_places`, `explore_destinations` and `recent_deals`.